**I removed someone who left the company from our Claude Team plan, so the bill drops automatically now, right?**

It doesn't. Removing a member triggers no immediate credit or refund. What you get is an open seat that can be assigned to another member. To pay less, you need to reduce the plan's total seat allocation, the number of seats your organization holds. An Owner or Primary Owner does that in Organization settings > Organization and access, through "Manage" under Total seats and then "Add or change seats." That reduction applies at your next renewal (the annual renewal date on annual plans), with no prorated refund when it's submitted.